Oskar's onboarding assistant knows that a style guide is published by one of its connected MCP servers, and it has the guide's address. He now wants to recognize, in his logs, the moment Claude opens that document, and to record where it came from.

The built-in tool that reads an MCP resource is named `ReadMcpResourceTool` in the Python Agent SDK. Its input consists of two strings:

```python
{
    "server": str,  # The MCP server name
    "uri": str,  # The resource URI to read
}
```

`server` says which MCP server to ask, and `uri` identifies the resource on it. Both are typed plain `str`, with no `None` option. Oskar matches on the full name `ReadMcpResourceTool` and logs those two values. The entries returned by the companion tool `ListMcpResourcesTool` also contain a `server` and a `uri` for each resource.